Priya runs a small online candle shop and spends Monday mornings switching between ad dashboards and her website statistics, trying to decide which campaigns deserve more money. She wants both kinds of numbers in one place, and she doesn't want a tool that could change her campaigns by accident.

Hermoso Ads Reporting, a plugin for Claude made by Hermoso AI and listed in the Claude marketplace, fits that need. It puts ad reports and website analytics in one answer, so she can see what to scale, pause or fix. The plugin is read-only: it reads her results and leaves any change to her.

To use it, Priya needs a Hermoso account, which is free to start. She adds the plugin with the "Add to Claude" button on its marketplace page.